An IT lead named Graham wants every analyst in his department to run the company's agent at the same effort level. So far he has relied on a note in the onboarding guide asking people not to change it, and several have changed it anyway.

Release 0.3.340 of the Claude Agent SDK for TypeScript added `lockedEffortLevel` to the `Settings` type. It is a managed setting for an effort level that people can't change, which replaces Graham's request with an enforced value.

Because it is a managed setting, Graham puts `lockedEffortLevel` in the managed settings for his department. Developers on his team who type their configuration against `Settings` find the key there from version 0.3.340 onward.